**Q: Where are the error types in Anthropic's Go SDK? I searched for `shared.ErrorCode` and came up empty.**

`ErrorCode` belongs to the `anthropic` package, so its name is `anthropic.ErrorCode`. The other shared error response types in the Anthropic Go SDK are in the `shared` package.

Three general types there are `shared.ErrorResponse`, `shared.ErrorObjectUnion` and `shared.ErrorType`. `shared.ErrorType` is both a response type and a params type.

The `shared` package also defines nine error objects:

- `shared.APIErrorObject`
- `shared.AuthenticationErrorObject`
- `shared.BillingErrorObject`
- `shared.GatewayTimeoutErrorObject`
- `shared.InvalidRequestErrorObject`
- `shared.NotFoundErrorObject`
- `shared.OverloadedErrorObject`
- `shared.PermissionErrorObject`
- `shared.RateLimitErrorObject`